**`setFullCostBasisInventoryConfiguration`: toggling full inventory**

`setFullCostBasisInventoryConfiguration` is a TRES Finance GraphQL mutation that turns full inventory saving on or off. The tres-cost-basis skill in the TRES Finance plugin for Claude Code explains that TRES trims old inventory lots by default to reduce storage. The mutation is meant for specific transactions where the user needs the complete inventory queue visible. Its arguments are `subTransactionId` and `enableFullInventory`.

```graphql
mutation SetFullCostBasisInventoryConfiguration(
  $subTransactionId: ID,
  $enableFullInventory: Boolean
) {
  setFullCostBasisInventoryConfiguration(
    subTransactionId: $subTransactionId,
    enableFullInventory: $enableFullInventory
  ) {
    success
  }
}
```